**Style guide: rows for levers that were never run**

Levers that get skipped still appear in the report of a measured latency search, the procedure that weighs many speed changes to a Claude API workload on an eval. These rules cover how to write such rows.

**Give every lever its row.** The options table has a line for each lever looked at, run or not, in five columns:

```
Option | What it moves | Status | Result: seconds, quality, cost | Note
```

The last column is where a measured lever's route is named and where a trade states what it gives up.

**Use the fixed statuses.** Write kept, dropped, can't tell or not tried. Words such as "skipped" or "deferred" are not among the values. A lever that never ran is "not tried".

**Never leave "not tried" bare.** Attach one of the eight reasons. Grouped for memory, they are:

- About the fit: doesn't apply here, not available, already in the baseline.
- About whether it was wanted or worthwhile: not asked for, small expected gain.
- About money: above your cost limit, out of budget.
- About evidence: needs an eval.

**Rewrites.**

- "Skipped, we do this today" becomes "not tried: already in the baseline".
- "N/A for this kind of workload" becomes "not tried: doesn't apply here".
- "Probably not worth it" becomes "not tried: small expected gain".
- "No way to judge quality yet" becomes "not tried: needs an eval".

**Match the diff.** When a not-tried lever comes with a code diff, tag that diff "proposed".